Looking up the buckets of several customers takes one filtered request, as long as it names no more than 10 user profile IDs. This applies to the Claude Admin API's list of registered buckets for Enterprise Frontier Safeguards (EFS), which the API calls External Storage and serves at `GET /v1/organizations/external_storage`. To match storage that your own organization holds, leave an entry in the filter empty. The filter that handles both cases is `user_profile_ids[]`.